**Briefing: What the Small Business Plugin's Format Preference Covers**

**Subject.** `small-business/shared/document-format.md`, in Anthropic's GitHub repository anthropics/knowledge-work-plugins, defines how an owner's preferred document format applies across the Small Business plugin.

**Scope.** It concerns documents meant to leave the conversation, for example a proposal, a job post or a hiring packet. Material read once and acted on in chat, including dashboards and call sheets, stays under the delivery rule of `shared/artifact-style.md`.

**Skills listed as governed today.**

- `proposal-builder`, at Step 5. The HTML artifact, a styled page in the conversation, is the default and is always offered. DOCX and PDF versions are made only when the owner's preference calls for them.
- `job-post-builder`. The job post and the interview guide take the preferred format, as they are typically pasted or read and not filed. The offer letter remains a real file by default because Phase 6 sends it to DocuSign. This is the override rule at work, the rule that a file required by an outside mechanism is produced regardless of preference, and the file says it is not an exception to that rule.

**Outputs deliberately left untouched.**

- The redline DOCX from `contract-review`, a lawyer markup format that the owner explicitly requests and that is not a default.
- The XLSX from `report-builder`/`report-pack`, which serves as a working data appendix and is not a stylistic document choice.
- `grant-rfp-writer`, where the submission format is dictated by funder portals and not by the owner.

**Stated reasoning.** According to the file, applying a personal-taste preference to a file that a third party requires in a specific format "would be the wrong fix."